`message.StopReason` decides whether the C# SDK's tool runner, a beta loop helper for the Claude API, sends another request. The loop continues after `tool_use`, `pause_turn` or `compaction`. Every other value ends it, and a state change made through `SetParams()` or `PushMessages()` on that turn does not keep it running. Code should therefore change state only when the stop reason is `tool_use`.

```csharp
await foreach (var message in runner)
{
    if (message.StopReason != "tool_use")
    {
        continue; // state untouched
    }
    // modify state here
}
```